**Q: We just stood up a self-hosted runner pool that's open to the whole company. Do I have to click through claude.ai for each channel, or can I script the rollout?**

You can script it. The Claude Tag API (beta, for Claude Enterprise organizations) lets you put a Slack channel or workspace on a runner pool that every member may use: set `environment_id`, the setting for where sessions run, to the pool's `ccpool_` ID.

Expect failures wherever a channel or workspace currently sits on a restricted pool, one that only some members may use. Changing that level's environment returns `400` with `runner_pool_restricted`, even though the destination is open to everyone. Collect those levels and hand them to an organization owner, who moves them off in claude.ai.